Festival-goers asked a film-festival guide two types of question. "What are critics saying about tonight's premiere?" needed fresh public information. "Are seats left for the 9 p.m. screening?" needed the organizer's ticket system, which was reachable as a remote MCP server.

Two Claude API launches in May 2025 matched those two needs. On May 7, 2025, Anthropic launched a web search tool in the API, which allowed Claude to access up-to-date information from the web. That suited the reviews. On May 22, 2025, the MCP connector launched in beta, allowing developers to connect to remote MCP servers directly from the Messages API. That suited the seat counts.

The guide's developer could choose by where the answer lived: the web search tool for the open web, and the MCP connector, a beta at launch, for the organizer's remote server.